A learner who asks Claude about a lesson won't find the exchange later in chat history, whether they look in Claude or in Claude Academy. The question and its answer also stay out of memory and out of model training. One form of retention does exist: the exchange is held for a limited time, for safety. These rules describe the data handling of Claude in Academy.